**What do the x and y numbers mean when I draw in Camera Mode with the Zoom Apps SDK?**

They are raw pixels measured against the `renderTarget` dimensions. That is how the Layers API reference in the Zoom plugin's zoom-apps-sdk skill (in the anthropics/knowledge-work-plugins repository) describes Camera Mode, the Layers mode that overlays content on the user's own camera feed. The `renderTarget` defaults to 1280×720, but it is configurable, so read the real size from the object that `zoomSdk.config()` returns instead of hard-coding it:

```javascript
const config = await zoomSdk.config({ /* ... */ });
const rtWidth = config.media.renderTarget.width;   // e.g. 1280
const rtHeight = config.media.renderTarget.height;  // e.g. 720
```

With those two values you can size and place elements relative to the actual render area.